**Making an MCP widget follow light and dark mode**

Native form controls in an MCP app widget follow the theme when `color-scheme: light | dark` is set, and the other colors switch when they are CSS custom properties overridden in a `:root.dark {}` block. The `.dark` class on the document root is toggled at two points: on every `onhostcontextchanged` event, from `ctx.theme`, and one time after `connect()`. This pattern for `@modelcontextprotocol/ext-apps` widgets is the recommendation of the messaging reference in Anthropic's `build-mcp-app` skill.

```js
const applyTheme = (t) =>
  document.documentElement.classList.toggle("dark", t === "dark");

app.onhostcontextchanged = (ctx) => applyTheme(ctx.theme);
await app.connect();
applyTheme(app.getHostContext()?.theme);
```